**The nested match under `MessageBatchResult::Succeeded`**

`MessageBatchResult::Succeeded(result)` is handled with a second `match` in Anthropic Rust SDK code that reads Claude Message Batch results. The inner match inspects the message's stop reason. `Some(StopReason::EndTurn)` prints the text, and the `other` arm catches messages that stopped for another reason, such as being refused or cut off. In the arm below, `id` is the line's `custom_id`.

```rust
MessageBatchResult::Succeeded(result) => match &result.message.stop_reason {
    Some(StopReason::EndTurn) => println!("[{id}] {}", result.message.text()),
    other => eprintln!("[{id}] Stopped: {other:?}"),
},
```